A platform engineer at a software company writes his macOS profiles by hand. To keep things tidy, he listed the settings for Claude Desktop and for Claude Code together in one block. After deployment, one tool picked up its settings and the other didn't, and no error appeared anywhere.

The shared block explains the symptom. When one `com.apple.ManagedClient.preferences` payload lists several preference domains, macOS can apply one and drop the others without an error. A hand-written profile should therefore give Claude Desktop its own payload: the domain `com.anthropic.claudefordesktop` goes in a separate payload from every other preference domain, including Claude Code's. He edits the profile so that the Claude Desktop payload contains only `com.anthropic.claudefordesktop`, moves the Claude Code settings and those of other apps out of it, and pushes the profile again through his MDM (device management tool).